Naming an output folder by its full path in the system prompt, and then picking the files up by hand, is the pattern for one kind of Claude Managed Agents (beta) environment. The folder should sit under the agent's working directory. The manual collection is needed because the worker in this setup does not upload deliverables and there is no `/mnt/session/outputs/` to write to. The environment in question is the self-hosted sandbox, created with `config: {type: "self_hosted"}`.